Iterating `stream.text_stream` in the Anthropic Python SDK gives Claude's text one piece at a time, and `print(text, end="", flush=True)` displays each piece on arrival. The synchronous and async Claude API patterns differ in the client and in the `async` keyword.

```python
request = dict(
    model="claude-opus-5-6",
    max_tokens=64000,
    messages=[{"role": "user", "content": "Write a story"}],
)

# Synchronous
with client.messages.stream(**request) as stream:
    for text in stream.text_stream:
        print(text, end="", flush=True)

# Async
async with async_client.messages.stream(**request) as stream:
    async for text in stream.text_stream:
        print(text, end="", flush=True)
```